REVIEW.md, the review guide in anthropics/anthropic-sdk-python, lists several Important findings about duplication and testing. A fix made to one copy of logic that exists more than once is reported. So is a behavior change with no test that fails before it and passes after. A hand-written list of fields, variants or names that generated code also carries is reported too, when a missed member would cause a bug and there is no tripwire test, meaning a test that catches the missed member.